`invalid_request_error` is the error type the Claude API returns when an image breaks the stricter dimension limit for large batches. That limit takes effect once a request holds more than 20 images, and it replaces the usual 8000x8000 px maximum for every image in the request, not just those past the twentieth. The error message refers to "many-image requests" and states the current limit in pixels, so the value to resize to can be read from the response.